A developer inherited the link between Claude and a university library's catalog server. Her new server certificate passes every OpenSSL test on her laptop, and she takes that as proof it will be accepted.

Those tests compare only local files. For an MCP tunnel in Claude Enterprise with your own certificates, she must also confirm that the certificate authority (CA) is active on the tunnel. The step can be skipped only if the CA was added earlier in the same task. From the directory that holds `ca.crt`, she prints its SHA-256 fingerprint:

```bash
openssl x509 -in ca.crt -noout -fingerprint -sha256 | cut -d= -f2 | tr -d : | tr A-F a-f
```

An Owner looks for that fingerprint under **Certificates** on the tunnel's page in claude.ai. If the CA isn't active because it was never added, she has it added. If it was revoked or has expired, the CA must be replaced.